**What happens to active Claude for Government sessions when a tenant restriction starts**

Being signed in already does not exempt anyone from a Claude for Government tenant restriction. Once the agency's proxy begins injecting its allowlist of tenant IDs in the `Anthropic-Allowed-Tenant-Ids` header, each request from a user whose tenant is not listed gets refused, including requests that an application sends in the background. These users see an error inside the product. Its text is "Your organization restricts which accounts can be used from this network. Contact your IT administrator."